Claude Science covers several design and scouting tasks in the early research stage that Anthropic's product guide calls "Discover and plan." On the design side, it handles experiment and protocol design, construct design and assembly strategy for ordering. It also runs competitive trial scans, which are cross-referenced with preclinical model availability. A further listed task is hypothesis generation, carried out against pathway and ontology references.